**I already sell on Amazon and I'm opening a TikTok Shop. Someone told me the AfterShip Channels plugin for Claude can carry my Amazon products over. Is that right?**

Yes, going by the plugin's own description. The Claude marketplace listing for AfterShip Channels for TikTok Shop says that sellers can publish DTC (direct-to-consumer) or Amazon products to their TikTok Shop. Publishing is one of three commerce jobs that the listing names. The second is keeping inventory, orders and fulfillment in sync, and the third is tracking how each TikTok Shop is performing. An Amazon seller is therefore one of the two cases the listing mentions by name, alongside a seller with DTC products.